Scheduled tasks in Claude Cowork have a requirement when they use a folder on your computer. Claude can access that folder only if the computer is on and awake and the Claude desktop app is open. A task set for every Monday at 7am that reads a billing export from a folder on your machine, for instance, needs those conditions met at that time.